Ads wear out fast, and brands need more new ones to test than most teams can produce. Volume was only half the problem Runway saw: performance data sat in ad tools, separate from where creative was made. With ads growing into one of Runway Agent's largest uses sooner than anticipated, Runway linked that agent to brands' accounts on Meta, Google, TikTok and LinkedIn. The result, Runway Ads, went into beta in September and reached general availability in October.